Hassan's weekly refactoring job normally finishes on its own, but this morning it seems frozen partway through, with no result and no error.

The job is a Claude Code cloud scheduled task (research preview) running on Anthropic's cloud in auto mode, where a classifier model allows or blocks actions that would otherwise need approval. Auto mode does not remove every pause. A run can still stop and wait for an answer to a permission prompt. One cause is an action that prompts even in auto mode, such as one that matches an ask rule. Another is repeated blocking: once blocks reach auto mode's repeated-block thresholds, a permission prompt can appear in the run's session.

To answer it, Hassan clicks the task in his list at claude.ai/code/routines to reach its detail page, opens the run from there and responds to the waiting prompt.